**The `need_body` verdict in srt-proxy**

`need_body` is the verdict a decider process sends when it wants the request body before deciding. `srt-proxy`, Anthropic Sandbox Runtime's standalone proxy, then returns up to `max` bytes (1 byte to 32 MiB) as base64:

```json
{"t":"verdict","id":7,"action":"need_body","max":1048576}
{ "t": "body", "id": 7, "data": "<base64>", "cut": true }
```

`cut` is present when the body was longer than `max`. The decider then answers with an allow or a deny. Each request gets one `need_body`, and a second breaks the protocol. While the proxy is reading the body, the decider may end the request with a deny and nothing else.